**Q: My lesson opens with a read-aloud and the kids have nothing to read at that point. How does `k12-lesson-plan-creation` represent that in `lesson.json`?**

The `student` field of `shared.anchor_task` is set to null. In the ELA mapping of Anthropic's `k12-lesson-plan-creation` skill, `shared.anchor_task` is where the anchor text or the shared writing prompt is registered. It has this shape:

```
{teacher: <how to introduce/read it aloud>, student: <the task as the student reads it,
or null when the launch is purely oral>}
```

The `teacher` field explains how to introduce the text or read it aloud. The `student` field normally holds the task worded as the student reads it, and it is null when the launch is purely oral, as yours is.